**Giving only some teams access to cloud work**

Rafael is an Owner of his company's Enterprise organization. He wants the platform team to run Claude Code cloud sessions and a smaller group to use Remote Control, without granting both to every role.

Enterprise custom roles are the tool for this. Claude Code 2.1.310 (October 23, 2026) added Claude Code cloud sessions and Remote Control permissions to Enterprise custom roles, so Owners can control access to each by role. Rafael gives the cloud sessions permission to the platform team's custom role and the Remote Control permission to the smaller group's role. The release also changed the admin settings: turning on Cloud sessions or Remote Control began asking for confirmation and listing the custom roles that have that permission. Rafael reads that list before he confirms.